`datahub-setup` is included in the DataHub Cloud plugin, which is listed in the Claude marketplace on claude.com. Its job is to verify and troubleshoot the connection to DataHub Cloud. It does this by confirming three conditions: the DataHub Cloud MCP server is reachable, authentication is working, and Claude can access the catalog. According to the plugin's listing, one occasion for using it is when the user wants to set up DataHub.